Some ways of cutting the wait in a Claude API application raise the bill. Moving to a larger model or a higher effort level does so. Extending the cache duration, pre-warming and keep-alives also carry a price. Hedged requests, concurrent subagents and fast mode complete the list. A developer with a fixed cost per task needs to recognize these eight before testing them, and the `/claude-api latency-optimize` workflow treats them as one category: levers that cost money, or paid levers.